For the second time, a revoke attempt fails on a token that leaked from a language-tutoring app's internal tooling. The developer considers retrying all afternoon.

For an MCP tunnel in Claude Enterprise, two failed attempts to revoke a leaked token call for the compromise response, which shuts the tunnel down and replaces it. Besides exposure of a private key, or of both a connect token and a setup token, these cases also trigger it:

- An intruder is suspected in a cluster or host that runs the tunnel stack. The response then covers each tunnel with an install there.
- An intruder is suspected in an Owner's account or session.
- Each install's certificate authority (CA) fingerprint was checked, and nobody can account for a CA or token on the tunnel.

When no compromise case applies, the procedure for responding to a leaked token is the one to use.